A scheduled task in Claude Cowork can run content drafting on a recurring basis. Set one up by asking Claude or by opening Scheduled in the sidebar. This example uses a customized /draft-content skill from the Marketing plugin:

```
Set up a scheduled task for every weekday at 9am: check Content for new briefs and run /draft-content on each, writing the full content set to a campaign subfolder.
```

The task writes the blog, landing page, emails and ad copy for each new brief.